**How do I ask Claude a question about a picture from TypeScript?**

Use the regular `client.messages.create` call in the Claude API TypeScript SDK (`@anthropic-ai/sdk`). The change is in the user message: `content` becomes an array of content blocks instead of a string. One block has `type: "image"` and a `source` object that says where the image comes from, and a text block next to it carries your question.

```typescript
import Anthropic from "@anthropic-ai/sdk";

const client = new Anthropic();

const response = await client.messages.create({
  model: "claude-opus-5-6",
  max_tokens: 16000,
  messages: [
    {
      role: "user",
      content: [
        {
          type: "image",
          source: { type: "url", url: "https://example.com/image.png" },
        },
        { type: "text", text: "Describe this image" },
      ],
    },
  ],
});
```

Image and question travel together in the same message, so vision needs no separate method.